**Recipe cards: proxied Claude clients for Bun and Deno scripts**

Both recipes use the Anthropic TypeScript SDK and its `fetchOptions` object, which passes extra options to `fetch` without replacing the function. Each runtime has its own proxy option, so pick the card that matches yours. The proxy is assumed to listen on `http://localhost:8888`.

**Card 1: Bun (1.0 or later)**

*Ingredient:* the proxy URL as a string.

```typescript
const client = new Anthropic({
  fetchOptions: { proxy: "http://localhost:8888" },
  logLevel: "debug"
});
```

*What you'll see:* no `logger` is set, so messages go to `globalThis.console`. That default logger shows headers and bodies, but Bun (like Node.js) collapses nested values, and the `messages` field reads `[Array]` instead of its contents. Use debug output for debugging only: its format may change between releases, and bodies might expose sensitive data.

**Card 2: Deno (v1.28.0 or higher)**

*Ingredients:* the `npm:` import specifier and an HTTP client created by Deno that knows the proxy.

```typescript
import Anthropic from "npm:@anthropic-ai/sdk";

const httpClient = Deno.createHttpClient({ proxy: { url: "http://localhost:8888" } });
const client = new Anthropic({
  fetchOptions: { client: httpClient }
});
```

*Watch the nesting:* the URL sits in `proxy.url` of the argument to `Deno.createHttpClient`. What goes into `fetchOptions` is the resulting object, under the key `client`.

**Variation for either card: one call that differs**

These recipes place `fetchOptions` on the client, which makes it the baseline for the script. A single request may bring a `fetchOptions` object too. If the two disagree, the request's version takes priority over the client's.